The organization members who can manage encryption keys are the people Anthropic usually emails when a Claude Platform workspace's key gets switched off. The trigger for that message is revoking or disabling a customer-managed key (CMEK), meaning the key you keep in AWS KMS, Google Cloud KMS, or Azure Key Vault and attach to a workspace. Claude Platform on AWS and Claude Models on Google Cloud (Anthropic managed) use another recipient. Enterprise Frontier Safeguards, one way to get CMEK, is in beta.